Sections 1-7 are what the total protocol should contain when the intervention details are done, and Claude is told to verify this before finalizing. Alongside that count, it checks for a successful append of the new content to the existing protocol draft and for a correct update of the protocol metadata. These three confirmations belong to the quality checks of Step 3 (Intervention Details) in the clinical-trial-protocol skill, part of Anthropic's anthropics/healthcare repository on GitHub.